**Which tracing standard does the Ruby SDK speak?**

*Evaluating the `anthropic` gem for a service where every outbound call has to appear in our traces. Does it support any tracing out of the box, and at what granularity?*

It uses OpenTelemetry. The Anthropic Ruby SDK emits a span, OpenTelemetry's record of one operation in a trace, for each request that it sends. The condition is on your side: your application has to register an OpenTelemetry tracer provider, and the SDK emits its spans when one is registered.

The granularity is therefore one span per request sent. A job that sends three requests to the Claude API through the SDK produces three spans. Getting them into your observability platform is a matter of your OpenTelemetry setup.